The Amazon S3 bucket behind a locksmith network's Claude dispatch helper has its folders nested one level down, inside `safeguards-data/`. A new hire has learned how deletion works for the top-level folders and wonders whether nested ones follow different rules.

They follow the same rules. When customer-owned storage for Enterprise Frontier Safeguards (EFS, in beta) uses `safeguards-data/`, each prefix under it is treated like the matching prefix at the top of the bucket, for both data removal and object-version protection.

For `slab/` under `safeguards-data/`, only the lifecycle rules can permanently delete a version, as long as versioning is on and the bucket policy keeps `NobodyHardDeletesSlabVersions`. For `media/` under it, the media-erasure role can permanently delete versions. A delete by the maintenance role only adds a delete marker, and the old version is removed at least 3 days later.